**Option combinations that silently disable a security feature**

Certain combinations of options can turn a security feature off silently. A user who wants these identified, down to the exact options and values, and who wants proposed fixes delivered as patch files, gets both from one stage of the attack surface analysis. The Claude Security plugin for Claude Code calls that stage the configuration interaction audit.